An admin at a property-maintenance dispatch service has been clicking through the Claude Console looking for a way to unblock an old helpdesk plugin. The plugin adds workspace members through the Admin API, can't send an access token, and keeps getting refused.

The control she needs is on the Security page, at https://platform.claude.com/settings/security, and it is called **Allow API keys to perform sensitive actions**. Sensitive actions are Admin API requests that can change who has access, weaken the organization's protections or move its data. Adding a workspace member is one of them, and every type of API key is blocked from them by default. An admin makes the exception by turning that setting on.

The change reaches beyond the plugin: a person who finds a leaked key can then perform sensitive actions too. She should return to the same page and switch it off when nothing needs it any longer.